`claude import` can report that it "is not yet available in this build" the first time it runs on a fresh Claude Code installation, even when the feature is available to that user. The command depends on a feature flag fetched from Anthropic, and Claude Code hasn't fetched it if no session has been started since installing. Start `claude`, wait for the session to load, exit, and then run `claude import` again.